**Unused new CA Secrets from a repeated step**

An unused new CA Secret is one left in a cluster because you repeated a step while replacing your own certificate authority (CA), meaning a CA and key you supplied, on a Helm install of a Claude Enterprise MCP tunnel. It's deleted in the final cleanup, after an Owner revokes the old CA, together with the old CA's Secret. Do this in each cluster. The cleanup never covers the `mcp-tunnel` Secret or the Secret currently named in `certificates.caSecret`.